**A colleague told me to switch on Web Search before asking Claude for an investment memo, but I can't find the toggle anywhere. Did I lose the feature?**

You may have the new Claude experience, which has no web search toggle. There, Claude searches the web when doing so helps, and you have nothing to turn on. If your version of Claude does show the toggle, enable Web Search to give Claude additional context on the company you're evaluating.

Web search is optional context for an investment memo. The required context comes from connectors to financial data providers such as Daloopa and S&P Global. That connector workflow uses capabilities available to Claude Enterprise customers and may need subscriptions or licenses with the providers.